**I've got dozens of cases in my Claude Code plugin's eval suite. Is there a fast way to spot the ones where the plugin made things worse?**

Scroll through `report.html` and watch the left edge of each case card. In the HTML report from `claude plugin eval`, a card gets a red left edge when that case's `Δ` is negative. `Δ` is the with-plugin score minus the score without the plugin, so a negative value marks a regression.

Every card also shows the case's own `Δ` and its with-plugin score. The score bar has a tick at the threshold, the score a case needs in order to pass, so you can see where the case landed relative to it.